# Essential telemetry in Claude Desktop on 3P

Essential telemetry is one of the telemetry categories that Claude Desktop on third-party (3P) sends to Anthropic. It is made up of three kinds of data: crash reports, error stack traces, and performance timings. Each report carries diagnostic metadata, namely the app version, the operating system, the error type, and redacted stack frames. Prompt content and response content are never part of essential telemetry. The managed-configuration key that controls the category is `disableEssentialTelemetry`.